**What `-f values.yaml` must contain in an MCP tunnel upgrade**

`-f values.yaml` supplies the values for a `helm upgrade` of a Claude Enterprise MCP tunnel, and the file it names should be the complete one. The same command carries the chart version and digest that you recorded:

```bash
helm upgrade mcp-tunnel \
  oci://us-docker.pkg.dev/anthropic-public-registry/charts/tunnel:<chart-version>@<chart-digest> \
  -n mcp-tunnel \
  -f values.yaml
```

Avoid `--reuse-values` here, since Helm can then hold on to a route you deleted.